# Pull request description: split "Stop" into two actions

**Product area:** operator console for Claude Managed Agents multiagent sessions (beta header `managed-agents-2026-04-01`), Python backend.

**Problem.** The console had one Stop control on each agent row, yet it sent `user.interrupt` without `session_thread_id`. Each agent works in its own session thread, and an interrupt with no thread named reaches every non-archived thread, the primary thread among them. Clicking Stop on one row therefore halted all agents.

**Change.** Two functions replace the old one:

```python
def stop_thread(session, thread):
    client.beta.sessions.events.send(
        session.id,
        events=[{"type": "user.interrupt", "session_thread_id": thread.id}],
    )

def stop_all(session):
    client.beta.sessions.events.send(
        session.id,
        events=[{"type": "user.interrupt"}],
    )
```

Services in other languages need the same field under their SDK's name: `sessionThreadId` (Java), `sessionThreadID` (PHP), `SessionThreadID` (C# and Go).

**New prompt after a row-level stop.** An interrupted child skips the report it would send the primary thread's agent at the end of a turn. If that agent is waiting on the child, it takes no further turn until a `user.message` or a different thread's report reaches it. The console now offers a text box for the operator's follow-up message.

**Workflow rows.** In sessions with dynamic workflows, neither function ends a workflow run, and `stop_thread` on a run's thread stops nothing, so those rows lose their Stop control. The confirmation for `stop_all` says that pending tool calls on other child threads will close and that calls pending on a run's thread may remain open.